The web content lead for a travel brand has realized that his pages now have two kinds of readers: people who visit the site, and AI models that refer to the pages. He wants to know whether one body of content can be organized to serve both, and who would actually make the changes.

Gradial, an AI-native platform for enterprise marketing operations, works on this under the name Generative Engine Optimization. According to Anthropic's case study on the company, Gradial helps brands structure web content for both human visitors and the AI models that reference it, and execution is built in. That fits Gradial's general approach, since its agents carry out workflow steps such as content authoring and QA. Generative Engine Optimization was also one of three areas, alongside campaign execution and cross-channel content optimization, where Gradial was expanding Claude's role.